Raw `output_format={...}` dicts are the uses of `output_format` that an `anthropic` Python SDK 0.x to 1.x upgrade affects. The same search also returns a form that 1.x left unchanged, the helper argument:

```
output_format={...}    # raw dict: affected by the upgrade
output_format=Model    # helper argument: unchanged in 1.x
```

Each match therefore has to be read to see which of the two it is before anything is edited.